Enterprise Frontier Safeguards (EFS) comes to an end for an individual customer once the platform serving them on Claude Platform has moved that customer's traffic off EFS and then removed the eligibility mark from their user profile. The order is traffic first, mark second. One exception applies: when the platform will go on serving the customer with zero data retention (ZDR), the mark stays in place. Deleting the customer's user profile removes the mark too.